A game studio's build engineer, Kwame, keeps a second terminal open with a script that watches the asset pipeline. He would like his team's Claude Code plugin to run it in the background for everyone.

A plugin monitor does this. Each monitor entry is a strict object with three required fields and an optional `when`. The `name` is an identifier that must be unique within the plugin. The `command` is a shell command that Claude Code runs as a persistent background process in the session working directory. The `description` is a short summary that appears in the task panel and in notification summaries.

```json
{
  "name": "asset-pipeline",
  "command": "\"${CLAUDE_PLUGIN_ROOT}\"/scripts/watch-assets.sh",
  "description": "Asset pipeline progress"
}
```

One restriction matters for Kwame: a monitor's `command` can't reference `${user_config.*}`, the placeholders for values that the plugin prompts users for. Entries go in `experimental.monitors` in `plugin.json`, or in `monitors/monitors.json`.